The Claude Managed Agents API (beta, header `managed-agents-2026-04-01`) returns no copy of a dynamic workflow. A dynamic workflow is the plan an agent writes when it starts a workflow run, which splits work into phases and threads. None of the session's event streams carries that text, and no endpoint serves it. A client can see the names and descriptions of the run and its phases, plus what each thread was given, but it has no call that fetches the workflow itself.